`client.Beta.Vaults.Credentials` is the part of the Anthropic Go SDK's beta API that manages the credentials inside a Claude Managed Agents vault: `New` adds one and `Update` rotates one. Operations on the vault itself, `New` and `Archive`, are one level up under `client.Beta.Vaults`. A vault holds credentials for MCP servers and is created first. Its `vault.ID` then serves for adding credentials and for attaching the vault to sessions.

```go
vault, err := client.Beta.Vaults.New(ctx, anthropic.BetaVaultNewParams{
    DisplayName: "Alice",
    Metadata:    map[string]string{"external_user_id": "usr_abc123"},
})
// vault.ID goes to client.Beta.Vaults.Credentials.New and to a session's VaultIDs
```